# Scope map: where each Claude web search setting lives

Web search on Claude Platform is configured at several levels, and knowing a setting's level tells you where to change it.

## Organization

An administrator controls availability in the Claude Console at platform.claude.com/settings/capabilities. Web search starts out enabled, and the administrator can disable it or restrict the domains it searches. While it is disabled, any Messages API request that includes the tool fails with a 400 `invalid_request_error` reporting that web search is not enabled, and the problem is not reported through an error code in a search result.

## Messages API tool entry

Each request carries its settings on the tool entry, next to `type` and `"name": "web_search"`. All of these are optional:

- `max_uses` caps the number of searches.
- `allowed_domains` or `blocked_domains`, never both, controls which domains supply results.
- `user_location` localizes results.
- `allowed_callers`, accepted by every tool version, controls whether Claude searches directly or from code execution.
- `response_inclusion` controls how search result blocks appear in the response and requires `web_search_20260318` or later.

## Turn or request

`max_uses` normally applies to a single turn, which can span several requests. Resumable Messages, in beta, narrow that scope. Once a turn is resumed with a resumption token, the limit applies to each request separately, so the turn's total can rise above `max_uses`. An application that treats `"max_uses": 5` as a ceiling for the whole turn has to account for this case.

## Managed Agents toolset

Claude Managed Agents includes web search by default in the agent toolset. Domain filtering with `allowed_domains` or `blocked_domains` and localization with `user_location` are both set on the toolset's `web_search` entry. `max_uses` is not available there.